**Q: Which of my accounts can Opus Growth pull answers from? Only ad platforms, or analytics too?**

Both, along with a few other services. The listing for Opus Growth, a Claude marketplace plugin, says it answers questions from the user's own data. On the advertising side it covers Google Ads, Meta Ads (Facebook and Instagram), Microsoft Advertising (Bing Ads), TikTok Ads, LinkedIn Ads, ChatGPT Ads, Apple Ads, Snapchat Ads and Reddit Ads. Beyond advertising, it covers Google Analytics 4 (GA4), Google Search Console, Google Tag Manager, Google Business Profile, Google Merchant Center, YouTube and WordPress. That comes to nine ad platforms and seven other data sources.